A contractor who runs a small plumbing crew wants to rearrange appointments by speaking to Claude, and he has two questions: how to link his calendar, and whether a stray remark could set off a change he never approved. For voice mode in the Claude apps, as updated on July 23, 2026, Anthropic answers both. A new tool is connected in Settings > Connectors, which is available on the Claude mobile, desktop or web apps, so he can set up Google Calendar from his office computer or his phone. As for control, Anthropic states that Claude will ask for permission before using one of the user's connected tools. When he asks aloud to push a meeting back, Claude requests his permission before using the calendar.